A code reviewer at a grocery delivery company flags a pull request. Its single Terraform configuration declares an `anthropic_workspace` for the new substitutions team and, a few lines below, the `anthropic_beta_agent` that is supposed to live in it.

The reviewer is right that one `terraform apply` cannot do both. The Anthropic Terraform provider, which is in beta, signs in before it plans, and the credential it signs in with decides which workspace Claude Managed Agents resources go into. At sign-in time the new workspace does not exist yet, so no credential for it is in play.

The author splits the work into two configurations. The first creates the workspace, using an organization-level credential. The second holds the agent and the other Managed Agents resources, and it runs afterwards under a credential for the workspace that the first one created.